**Can the analytics APIs return conversation content?**

*I can see message counts in Enterprise analytics. Is the text of conversations, or a raw event log, in there somewhere too? Separately, a non-technical teammate just wants to glance at adoption.*

For conversation content, look to the Compliance API rather than the analytics APIs. It is the right choice for governance and auditing use cases, which cover individual user actions, raw activity events and conversation content. The Claude Code Analytics API and the Claude Enterprise Analytics API report productivity, engagement, adoption and cost metrics.

Your teammate can skip the APIs entirely. The Analytics dashboard in claude.ai shows engagement and adoption data inside the product, with no programming involved, at https://claude.ai/analytics/activity.